**The `--load` flag in the MCP Inspector**

`--load` tells the MCP Inspector to load-test a tool, calling it repeatedly and concurrently, instead of calling it once. The flag requires `--method tools/call` together with `--tool-name <name>`, or a scenario in place of the named tool. It is also the prerequisite for the rest of the family: each `--load-*` flag, such as `--load-concurrency` or `--load-duration`, requires `--load`.

```bash
mcp-inspector --cli <server> --method tools/call --tool-name search \
  --tool-arg query=mcp --load --load-concurrency 20 --load-duration 30
```